A user profile returned by the Claude API's beta endpoint `GET /v1/user_profiles` has, in the example response, `type` set to `"user_profile"` and an `id` such as `uprof_011CZkZCu8hGbp5mYRQgUmz9`. Its other fields are `access_type`, `created_at`, `updated_at`, `name`, `metadata`, `enforcement_status`, `enforcement_actions`, `policy_attestations`, `external_user_details` and `programs`. This excerpt omits the last two:

```json
{
  "id": "uprof_011CZkZCu8hGbp5mYRQgUmz9",
  "access_type": "application",
  "created_at": "2026-03-15T10:00:00Z",
  "enforcement_actions": [],
  "enforcement_status": "unrestricted",
  "metadata": {},
  "name": "Example User",
  "policy_attestations": {},
  "type": "user_profile",
  "updated_at": "2026-03-15T10:00:00Z"
}
```